# Polish in drawn graphics: the slack-gif-creator approach

The `slack-gif-creator` skill, part of Anthropic's `anthropics/skills` repository, sets a visual standard for the animated GIFs it helps Claude make: "A good Slack GIF should look polished, not like placeholder graphics." Its advice covers line weight, depth, shape and color.

Line weight has the firmest rule. Outlines and lines are always to be drawn with `width=2` or higher, because the skill judges that thin lines at `width=1` look choppy and amateurish.

Depth comes from backgrounds and layering. The skill suggests a gradient behind the subject and several shapes stacked for complexity, such as a star with a smaller star inside it. A plain circle should gain highlights, rings or patterns. A star can be given a glow by drawing larger, semi-transparent versions behind it. Shapes can also be paired, stars with sparkles or circles with rings.

For color, the skill asks for vibrant, complementary choices and for contrast: light shapes get dark outlines and dark shapes get light ones. Complex figures such as hearts and snowflakes are built from combinations of polygons and ellipses, with points calculated carefully for symmetry and details added, like a highlight curve on a heart.

Several of these needs have convenience functions in the skill's `core.frame_composer` module:

```python
from core.frame_composer import (
    create_blank_frame,         # Solid color background
    create_gradient_background,  # Vertical gradient
    draw_circle,                # Helper for circles
    draw_text,                  # Simple text rendering
    draw_star                   # 5-pointed star
)
```

The gradient advice points specifically to `create_gradient_background`.